**Bash input redirection checks in Claude Code 2.1.232 and 2.1.233**

Bash input redirections, written `< file`, became permission-checked in Claude Code 2.1.232, on all platforms, in the same way as their argument spellings, where the file is passed as an argument. The change did not last. Version 2.1.233 reverted it, and the Claude Code changelog entry for that release said "a narrower version will return in a later release".